Claude Opus 5 has thinking on by default. In the Anthropic C# SDK, a `MessageCreateParams` without `Thinking` runs adaptive thinking on this model, the same as sending `ThinkingConfigAdaptive`; in that mode the model decides when and how much to think. Opus 4.8 and Opus 4.7 differed, since omitting the property there meant no thinking. Claude Opus 5 accepts `ThinkingConfigDisabled` only at effort `high` or lower, and combining it with `xhigh` or `max` returns a 400.